**Claude Code's critical memory usage warning**

The critical memory usage warning is a notice that Claude Code displays when a session's heap memory passes 2.5GB. It is tied to current memory use, so it isn't permanent: once memory use drops back below 2.5GB, the warning disappears. The same 2.5GB figure governs both when the warning appears and when it clears.